Priya runs a platform team that already hands Claude pull requests during the day through Claude Tag. She now wants a dependency check to run every Monday morning with nobody present, and she has started drafting a request for a second set of GitHub credentials for the unattended job.

She can drop that request. Claude Tag's scheduled jobs, called routines, reach GitHub over the same connection that interactive work uses. That connection is the Claude GitHub App, Claude's own GitHub identity, which an organization links once under **Organization settings > Git providers**. Because her organization is already linked, there is no additional GitHub configuration for scheduled work. Priya only needs to set up the routine itself, and its runs use the existing GitHub connection to reach the repository.